Months after putting Claude on her Debian laptop, a physics graduate student named Ines notices that her version has never changed. She had installed it from a file that she downloaded.

Claude Desktop on Linux (beta) doesn't update itself. New versions arrive with the system's regular package updates:

```
sudo apt update && sudo apt upgrade
```

A downloaded .deb file, however, doesn't opt the machine into those updates, which explains what Ines sees. The file download is the fallback for people who can't install using apt. They download the .deb for their architecture (x64 or arm64) and install it, for example:

```
sudo apt install ~/Downloads/claude-desktop_amd64.deb
```

Installing with apt, or setting up Anthropic's apt repository, is highly recommended. Once Ines sets up the repository, Claude Desktop updates come through her usual upgrade command.